**Null inside an inline table: skip it or write it? (toml 0.10.2 port, code-migration-kit run1)**

Write it. The run1-toml difference report in Anthropic's code-migration-kit-with-claude-code repository proposed, in Amendment 7, that null entries inside inline tables must be emitted, never skipped. The scratch TypeScript port had silently dropped them. The amendment would extend the rulebook's None→null row, which maps Python's `None` to JavaScript's `null`. When `null` reaches `dump_value` or `dump_inline_table`, the port renders `"null"` where Python renders `"None"`. The report proposed declaring that text divergence accepted and parity-normalized, so that it would be normalized when the port's behavior is compared with the Python original.